**The legal-clinic configuration file**

`~/.claude/plugins/config/claude-for-legal/legal-clinic/CLAUDE.md` holds the configuration of Anthropic's Claude for Law School Clinics plugin. The supervision model that the professor picks during the cold-start interview (formal review queue, configurable flags or lighter-touch) can be changed later by editing this file. Because the path is version-independent, the stored configuration survives plugin updates.